**Does the customer have to approve my app again?**

Only in three situations. With linked billing, a Claude Platform beta, a rejected customer access token is first handled by resending with the latest token or by refreshing. Ask the customer to link again when the refresh comes back with `invalid_grant`, when you have no refresh token to try, or when their user profile reads **Unlinked**. This rule covers the Claude API's 401 `authentication_error` on requests made with a customer's access token.